Why can a long prompt be cheap in a Claude-powered app and a short one costly? Spending follows the extra actions that the wording triggers. A passage that causes nothing to happen added almost no cost in measurements, provided that it was cached, and the result makes no such promise for uncached text. Length is therefore the wrong yardstick when estimating which part of a cached Claude prompt is expensive.